# Keys that keep Code Mode off on managed devices

`allowedEgressHosts`, `allowedWorkspaceFolders`, `disabledBuiltinTools`, and `builtinToolPolicy` can each keep experimental Code Mode (Claude writing scripts that call its tools) off in Claude Desktop on third-party (3P). On a device configured from a bootstrap server or a managed source such as an MDM profile, it stays off while:

* `allowedEgressHosts` doesn't contain `*`, unless Code Mode is allowed where the sandbox is required
* `allowedWorkspaceFolders` is set
* `disabledBuiltinTools` removes a tool from Code sessions
* `builtinToolPolicy` sets a tool or rule to `"ask"`

One condition is enough. An SSH host session already in Code Mode can stay in it until the user archives or deletes it.